**Design note: moving a PHP service across Claude model generations**

Our service uses the Anthropic PHP SDK and was written for a model older than the 4.6 generation. There, extended thinking (reasoning before the answer) needs an explicit token budget of at least 1024 that is also smaller than `maxTokens`:

```php
maxTokens: 16000,
thinking: ['type' => 'enabled', 'budgetTokens' => 8000],
```

That shape does not carry forward. Opus 4.6 and Sonnet 4.6 mark it deprecated, and Opus 4.7+, Sonnet 5+ and Fable / Mythos 5/5.1/5.2 answer it with a 400. The request builder therefore emits budgets only for the older models and uses adaptive thinking for the rest.

Omitting the argument is not a neutral choice either. On Opus 4.8 and Opus 4.7, a request with no `thinking:` gets no thinking. On Claude Opus 5 the same request thinks adaptively, exactly as if `['type' => 'adaptive']` had been sent. To keep the intent visible, the builder always states the mode:

```php
$message = $client->messages->create(
    model: 'claude-opus-5-6',
    maxTokens: 16000,
    thinking: ['type' => 'adaptive', 'display' => 'summarized'],
    messages: [['role' => 'user', 'content' => 'Solve: 27 * 453']],
);
```

Depth needs a replacement control once budgets are gone. For Claude Opus 5.6, Claude Sonnet 5.6 and Claude Opus 5.5, that control is effort, set in `outputConfig:`. A switch from Claude Opus 5 to any of those three changes the default effort from `high` to `medium`, so the default should be checked when the model ID changes.